# Worked Example: Configuring a Seminar-Style Housing Clinic

Suppose a supervising attorney runs a seminar-style housing clinic and uses `/legal-clinic:build-guide`, from the legal-clinic plugin in the `anthropics/claude-for-legal` repository, to write the guide that student-facing skills will read.

**Intake.** She is shown the plugin's generic Housing defaults, which `client-intake` also uses: housing type, what happened, lease, habitability and timeline. An Immigration supervisor would instead see status, entry, prior applications, country conditions, family, criminal history and timeline urgency.

**Posture.** A pedagogy posture divides the work between skill and student. She picks "teach," which `build-guide` calls the slowest and most pedagogical option, good for seminar-style clinics or when learning is the primary goal. Her students draft, and the skill produces no work product, gives Socratic feedback and shows models only after two attempts. Posture can differ by document type, so she overrides it for memos:

```
pedagogy_posture_default: teach
pedagogy_posture_memo: assist
```

The other two overrides are `pedagogy_posture_client_letter` and `pedagogy_posture_draft`. If she names a document type that the skills don't currently have, the intended posture goes into a `pedagogy_posture_other:` block with a note for future skills to read.

**Gates.** She cannot loosen three review gates. Letters giving substantive advice or bad news, draft court or agency filings, and status updates to a court always route through her.

**Other plugins.** For housing clinics the skill suggests `litigation-legal:subpoena-triage` when a client brings in a subpoena: the student drafts the response plan and she signs off. It also suggests `privacy-legal:triage` to any clinic, for matters where personal data is shared outside the clinic.